`/auto-mode-setup isn't available in this environment.` is the message Claude Code prints when you type `/auto-mode-setup` in a cloud session. The command, which drafts `autoMode.environment` entries describing trusted infrastructure for the auto mode classifier, doesn't run there. Open an interactive Claude Code session in your terminal and run it in that session instead.